A mobile Cowork session, a scheduled Cowork task running in the cloud, and the cloud continuation of a unified-experience chat all receive one label in the Claude Enterprise Compliance API: `cowork_remote`. A Slack conversation with Claude Tag is labeled `claude_tag` instead, while work in the new projects experience is labeled `claude_projects`. The label lives in a remote session's `product_surface` field. Code that sorts sessions by product needs a path for `null`, which the field allows, and for values that ship later.